Marking a course as done in your training records shouldn't hinge on a Claude Academy badge: not all courses award one, and deletion or revocation can take one away. Claude Enterprise organizations (HIPAA readiness not enabled) that list enrollments through the Admin API have a proper test, shown here with the Python SDK:

```python
for enrollment in enrollments:
    if enrollment.status.type == "completed":
        print(enrollment.course_id)
```

An enrollment is a member's record in a course. The deciding field is `status.type`, and the example completed status carries a `completed_at` timestamp beside it.